**Q: Do I really need to define a whole class just to run a few lines around each Claude API request in PHP?**

A class is optional. The Anthropic PHP SDK feature you want is middleware, which runs your code around every HTTP request the client sends, and it comes in two forms. One is a callable that takes the request and `$next`. The other is an instance of a class that implements `Anthropic\Middleware`, whose `handle()` method has that same signature. The `middleware` request option accepts both, so a closure is enough for a few lines:

```php
use Psr\Http\Message\RequestInterface;
use Psr\Http\Message\ResponseInterface;

$tagger = function (RequestInterface $request, \Closure $next): ResponseInterface {
    return $next($request->withHeader('my-header', 'value'));
};

$client = new Client(requestOptions: ['middleware' => [$tagger]]);
```

Calling `$next` passes the request down the chain and sends it.